**Q: I just turned on OpenTelemetry for Claude and one call produced two spans named `anthropic.messages.create`. Is my request being sent twice? And will a fallback model add more?**

One request was sent; two sources reported it. The Anthropic SDK emits `anthropic.messages.create` with kind `CLIENT` for each Messages request, whether streamed or not. The Claude API emits a span of the same name with kind `SERVER` for each `POST /v1/messages` request that it authenticates. The span kind tells you which is which.

Fallbacks don't multiply the API's span. The API emits one `anthropic.messages.create` span per request, even when a fallback model ends up serving it.